**I've been asked to be the "test user" for a new MCP tunnel at work (we're on Claude Enterprise). I don't know Kubernetes at all. What am I supposed to do?**

Your part happens entirely in claude.ai, and it only requires being a member of the organization. An Owner has already added the MCP server as a custom connector. Find that connector in your connector settings and click **Connect** to sign in. Then ask Claude to use one of the connector's tools.

Tell the engineer right away when the call happens, because they need to read the `mcp-proxy` log within 2 minutes of it. A `request completed` line with status `200` or `202` at the time of your request means the tunnel works. If it runs on several clusters or hosts, expect to repeat the call.